**Q: I know the Zoom Video SDK command channel on Web. Presumably the native Linux and Windows SDKs use the same `send()` call and `command-channel-message` event?**

They don't; sending and receiving both have different names there. According to the cross-platform comparison in the Zoom plugin's Web example, the native SDKs send with `sendCommand`. A broadcast passes a null user: `sendCommand(nullptr, msg)` on Linux and `sendCommand(NULL, msg)` on Windows. A targeted command is `sendCommand(user, msg)` on both platforms. The Web equivalents are `cmdClient.send(msg)` and `cmdClient.send(msg, userId)`.

For receiving, Linux and Windows deliver commands through the `onCommandReceived` callback, whereas the Web SDK uses the `command-channel-message` event.